Jonas writes test suites for an e-commerce company. His team lead told him to "use Haiku" in Claude Code for a batch of test files, without saying which version or how to ask for it.

There are two Haiku models to choose from in Claude Code. Haiku 5.5 has the model ID `claude-haiku-5-5`, and Haiku 4.5 has the model ID `claude-haiku-4-5-20251001`, which ends in a date. Once Jonas knows which one the lead meant, he opens a fresh terminal session and passes that ID to the `--model` flag, which applies to that session only:

```bash
claude --model claude-haiku-5-5
```

or

```bash
claude --model claude-haiku-4-5-20251001
```

If he already has a session running, in the terminal or in Claude Desktop, typing `/model` lets him choose a model from an interactive menu instead.